**Giving Claude Tag network reach with no credential attached**

Not every host Claude contacts from a Slack channel session needs authentication added. A request can leave the sandbox with no credential when the environment used by the scope's sessions permits the host through its network access setting, as long as no domain entry limits that host. It can also do so when a domain entry applying to the channel permits the host, method, and path, and the domain matches no credential or outranks one. In Claude Tag these two routes are environment network access and allowed domains, both checked by Agent Proxy.